Netomi's ADX (Agentic Digital Experience) uses multi-objective optimization as a visit unfolds, according to Netomi President Justin Wexler. It balances the chance of an immediate purchase against that purchase's effect on returns, customer satisfaction and the longer-term relationship. Wexler illustrated this with a hypothetical retailer seeking more repeat purchases: a returning customer might see an easy way to reorder something they buy regularly, while someone who just bought that product wouldn't be prompted to buy it again.